**Q: Certifications, encryption, and where sessions run for Claude Code for Enterprise?**

Anthropic lists three credentials for Claude Code for Enterprise: SOC 2 Type II, ISO 27001 and ISO 42001. It also states that the product is encrypted in transit and at rest. Where a session runs depends on its type. A local Claude Code session runs on the user's own machine and calls the model API directly. A cloud session runs in an isolated virtual machine.